The finance lead at a real-estate listing site asks for one figure: how much would be saved if the site's Claude features thought less hard or ran on a cheaper model. The engineer has no test set yet, and one feature, neighborhood reports, dominates the bill.

On the Claude API, effort and model choice are tradeoff levers that exchange cost for intelligence. Their savings ceiling comes from taking the published tradeoff curves on Anthropic's Cost Optimization page and applying them to the biggest spend concentrations, here the neighborhood reports. The engineer reports a range instead of a single number, because the quality cost is unknown until an eval runs. A cheaper model that fails still bills its tokens and then the retry, which matters because the unit is cost per completed task. If she cannot fetch the page, she states the ceiling as a relative bucket.